A credit analyst is tired of asking an AI tool a question with five parts and getting answers to three. She wants to know whether any newer model keeps the whole request in mind. Hebbia, an AI platform for institutional finance, tested this through its agent system, which uses the tools of its chat product on open-ended analysis across several sources. In Hebbia's testing, reported on July 13, 2026, Claude Fable 5 held every part of a multi-part request at once, answered all of the parts, and cited each answer back to its source. Hebbia found that Claude Fable 5 tracked complex queries that prior models kept dropping.